**To keep the rule list short, can I group Ether and a few other asset classes into one Tres Finance inventory rule?**

The tres-erp-rule-suggestions skill in the TRES Finance plugin says never to do that, because several asset classes in a single inventory rule break reconciliation. An inventory rule is one that assigns transactions to an `inventory_account`, and the skill gives each significant asset class a rule of its own. A single-asset rule in `rules.json` looks like this:

```json
{
  "name": "ENA Inventory",
  "conditions": {
    "asset_class": [{"name": "Ethena", "verification_status": "verified"}]
  },
  "accounts": {
    "inventory_account": "019cb750-28f8-72b7-8af0-8c9fba1d7555"
  },
  "is_ignore": false
}
```

Ether would need a second rule of the same shape. In `by_asset` mode, low-volume assets can fall back to the generic inventory account set on the default rule.